**Q: I'm building the MCP weather server in Rust and don't see a `match` on tool names anywhere. How do calls reach my methods?**

Two macros from the `rmcp` crate handle it in the Rust version of the Model Context Protocol (MCP) weather tutorial (revision 2026-07-28). `#[tool_router]` goes on the server's `impl` block and automatically generates the routing logic. `#[tool]` goes on each method that should be an MCP tool, meaning a function the LLM can call with user approval.

```rust
#[derive(Clone)]
pub struct Weather {
    tool_router: ToolRouter<Weather>,
}

#[tool_router(router = tool_router)]
impl Weather {
    fn new() -> Self {
        Self {
            tool_router: Self::tool_router(),
        }
    }
    // methods marked with #[tool(...)] go here
}
```

The weather server marks `get_alerts` and `get_forecast` with `#[tool]`, so you write no dispatch code for them.